A graduate student, Ifeoma, uses a Python script to let an agent tidy her analysis folder. The script already asks her yes or no in the terminal, but she isn't sure what to hand back afterwards.

The Python Claude Agent SDK expects the `can_use_tool` callback to return one of two result classes. `PermissionResultAllow(updated_input=input_data)` lets the tool execute with the original or a modified input. `PermissionResultDeny(message=...)` stops the tool from executing, and Claude sees the message. Both classes come from `claude_agent_sdk.types`, along with `ToolPermissionContext`, the type of the third argument.

```python
from claude_agent_sdk.types import (
    PermissionResultAllow,
    PermissionResultDeny,
    ToolPermissionContext,
)


async def can_use_tool(
    tool_name: str, input_data: dict, context: ToolPermissionContext
) -> PermissionResultAllow | PermissionResultDeny:
    print(f"Tool: {tool_name}, input: {input_data}")
    response = input("Allow this action? (y/n): ")
    if response.lower() == "y":
        return PermissionResultAllow(updated_input=input_data)
    else:
        return PermissionResultDeny(message="User denied this action")
```

In this code, any answer other than `y` or `Y` counts as a denial.